**Letting Claude see where form fields sit**

To work out where the fields of a PDF form are and what type each one is, Claude can look at pictures of the pages. An Agent Skill (a `SKILL.md` instruction file plus bundled resources) arranges this by first rendering the PDF with a conversion script that its author supplies:

```bash
python scripts/pdf_to_images.py form.pdf
```

The next instruction asks Claude to examine every page image and identify the fields. This technique, called visual analysis, relies on Claude's vision capabilities to make sense of layouts and structures. It is recommended for any Skill input that can be turned into an image.